The settings-before-start requirement applies to a Team or Enterprise claude.ai login saved by the Claude Code CLI or VS Code extension: Anthropic usually requires the organization's server-managed settings before a session starts, and this takes precedence over normal launch behavior. When it applies, a developer can't start a session if Claude Code has neither the settings nor a recent cached copy, in which case check that the machine can reach `api.anthropic.com`. An expired sign-in also blocks startup until the developer runs:

```
claude auth login
```

Startup messages containing `before a session can start` or `Your Claude session has expired` indicate the requirement.